**`pricing.overrides` and prompt length**

A `pricing.overrides` row sets the rates that a Claude apps gateway's usage meter uses for requests served by a matching upstream; overrides require v2.1.227 or later. When a row matches a request, its rates apply at any prompt length. A list-price long-prompt rate, such as the higher rate that Claude Haiku 5.5 has for prompts over a token threshold, is therefore not used for that request. The exception is a row that sets `long_prompt`: such a row isn't bound to the same rates at every prompt length.